**When a Claude Code skill loads with an instruction to run a command first**

Sometimes a Claude Code skill loads even though one of its `` !`<command>` `` commands needs approval. In place of an abort, Claude is told to run that command first, and the call Claude makes is checked like its other calls in that mode. The handoff isn't available when the skill has `context: fork` and sets `agent`, or when the session gives Claude no access to the shell tool used for injected commands; both of those abort. This is the behavior of auto mode.